A lab technician has two chores left on a Friday: annotate a new sample using a model already trained on labeled cells, and merge two separate datasets. She keeps forgetting where the output folder goes in each command. In the scvi-tools skill of Anthropic's Bio-Research plugin, the two scripts order their arguments differently.

Label transfer, which uses the scANVI model, takes a reference model directory, then the query file with the new data, then the output directory:

```bash
python scripts/transfer_labels.py ref_model/ query.h5ad results/
```

Multi-dataset integration puts the output directory first and lists the datasets after it:

```bash
python scripts/integrate_datasets.py results/ data1.h5ad data2.h5ad
```

So `results/` comes last for `transfer_labels.py` and first for `integrate_datasets.py`. Her new sample takes the place of `query.h5ad`, and her two datasets replace `data1.h5ad` and `data2.h5ad`.